**Calling `threads.archive`: precondition and return value (Python SDK)**

`client.beta.sessions.threads.archive` succeeds only on a session thread whose status is `idle` in Claude Managed Agents (beta). A thread waiting on `requires_action`, meaning it needs something from your client, counts as idle and can be archived directly. The Python SDK call takes the thread ID plus a `session_id` keyword, and its result exposes `status` and `archived_at`:

```python
archived = client.beta.sessions.threads.archive(thread.id, session_id=session.id)
print(archived.status, archived.archived_at)
```